**Ask the administrator: a letter about desktop work and CMEK on Claude Enterprise**

*"My team lives in Claude Desktop and Outlook. Our organization has a customer-managed encryption key (CMEK) for Claude Enterprise. Is it fair to say that whatever we do from our laptops is under that key, and what would break if the key were unavailable?"*

Much of it is covered, though the boundary follows the type of data and not the device. Cowork in Claude Desktop is encrypted with your organization's key. So are Office agents, a group that includes Claude for Outlook, and the files people attach to chats and projects. Backups and snapshots inherit the key.

The item most likely to surprise your team is Cowork **Global instructions**. Although they shape Cowork, they are encrypted with Anthropic's key. The same holds for the **Instructions for Claude** section in Personal preferences. Each is an account-level setting that a user carries into all of their organizations.

Partial coverage also shows up on Security posture attestations, where your key protects the comments while the remainder of each attestation lies outside it.

As for an unavailable key, one concrete effect concerns the Compliance API and its local session transcripts, which come from sessions on users' machines. Those transcripts are encrypted with your key. If it can't be used, a call to the messages endpoint gets 503 Service Unavailable where the transcript content would have been. Session metadata continues to be listed, so anyone reading that API can see that a session exists without being able to read what was said in it.